**How does a RAG system decide which chunk of my document to hand to Claude?**

It compares embeddings, the number vectors that represent pieces of text. In a retrieval-augmented generation (RAG) pipeline, the application embeds the user's query and asks the vector database for the stored embedding closest to that query embedding. The chunk behind the closest embedding becomes the context in Claude's prompt.

"Closest" is determined with cosine similarity: the database calculates the cosine of the angle between the query vector and a stored vector. The result falls between -1 and 1, and vectors that point in nearly the same direction score near 1.0. A question about the software engineering department, for instance, retrieves the software engineering section of a report because its embedding is the most similar.